**What to try before trimming IdP groups for oversized headers**

Reducing the number of groups that the identity provider (IdP) emits is the last remedy when a Claude apps gateway rejects requests for oversized headers. The gateway's version comes first: anything earlier than v2.1.284 should be upgraded. Next is the configuration, where an existing `limits.max_request_header_bytes` key should get a higher value or be deleted. Cutting the IdP's groups is for gateways where those two checks don't apply, or where requests keep failing after them. This order is the fix for `431` errors.